playwright-mcp is an MCP server that gives Claude browser automation capabilities, intended for testing and troubleshooting. MCP, the Model Context Protocol, is how Claude Code links to external services and tools, and playwright-mcp is one of the popular servers for development work. Connecting it to the MCP client built into Claude Code adds browser automation to Claude's abilities.